Some applications would rather pay the regular price for a retry than receive an error when a refusal's credit token fails. On the Claude Messages API, fallback credit (beta) returns a 400 for a failed token unless the retry asks to be served anyway. To ask, change the shape of `fallback_credit_token`: wrap the token string in an object with a `mode` key, written as `{"token": token, "mode": "best_effort"}`. The setting that gets the retry answered at normal pricing is therefore `"mode": "best_effort"`.